**Project Glasswing and Anthropic's case for faster defense**

Anthropic described Project Glasswing as its urgent attempt to put the strong cybersecurity capabilities of Claude Mythos Preview, then its newest frontier model, to use for defensive purposes. The announcement came with a technical blog post, and together they described how AI models are rapidly reducing the resources, time and skill needed to find and exploit vulnerabilities in software.

Later the same week, Anthropic published "Preparing your security program for AI-accelerated offense," an initial set of recommendations for defenders. The advice drew on what Anthropic's security teams and researchers had observed and learned while using frontier AI models to secure real codebases and systems. Anthropic said it would update the guidance as it and its Project Glasswing partners continued their cybersecurity work.

The argument for acting rested on one observation and one forecast. The observation concerned the time of writing: according to Anthropic, publicly available models below the level of Claude Mythos Preview could already find serious vulnerabilities that traditional reviews had missed for long periods. The forecast was that models of similar capability to Claude Mythos Preview would be widely available before long. Anthropic predicted that within the next 24 months, vast numbers of bugs that had sat unnoticed in code, possibly for years, would be found by AI models and chained into working exploits.

Anthropic added that the change "works both ways." Attackers can use AI to move faster, and so can defenders who adopt AI tools to secure themselves.